Covering all of May 2026 in a connector usage range means ending it on 2026-06-01, because the end day is excluded. The end cannot be later than today (UTC) or more than 366 days after `starting_date`, and it is accepted only when `starting_date` is present. Leaving it out means today, fixed at the first page and kept for every later page. This is `ending_date` on the Claude API's beta Get Connector Usage endpoint, which needs a Claude Enterprise plan and a `read:analytics` key:

```
GET /v1/organizations/analytics/connectors?starting_date=2026-05-01&ending_date=2026-06-01
```